Organization instructions, which owners on Claude Team and Enterprise plans set for everyone in chat, Claude Cowork, and Claude Code, should state exactly what Claude is supposed to do. A vague line such as "be professional" is the kind to avoid. A concrete replacement names the behaviors: "Respond in formal English. Don't use contractions, slang, or emojis."